`anthropic.AnthropicBetaManagedAgents2026_04_01` is the managed-agents beta constant of the Anthropic Go SDK. When listing the files of a single Claude Managed Agents (beta) session, it is placed in the `Betas` field of `anthropic.BetaFileListParams`, a slice of `anthropic.AnthropicBeta` values. Its companion field is `ScopeID`, which receives the session ID wrapped in `anthropic.String`. The filled struct is handed to `client.Beta.Files.ListAutoPaging`, which then lists that session's files only.

```go
params := anthropic.BetaFileListParams{
    ScopeID: anthropic.String(session.ID),
    Betas:   []anthropic.AnthropicBeta{anthropic.AnthropicBetaManagedAgents2026_04_01},
}
files := client.Beta.Files.ListAutoPaging(ctx, params)
```